Nobody at a weather-alert writing service has enabled any data program on the AWS account that carries its utility customers' Claude traffic on Amazon Bedrock, so the developer considers skipping the steps that disable them. The account is one of many in an AWS Organization run by another department.

The steps still matter for an Enterprise Frontier Safeguards (EFS) platform. If the AWS Organization enrolls, the account can inherit EFS and Enterprise Data Controls, and explicit opt-outs prevent that:

```bash
aws bedrock put-trusted-access-program-account-enrollment \
  --program-identifier anthropic-efs \
  --opt-in disabled \
  --region us-east-1

aws bedrock put-trusted-access-program-account-enrollment \
  --program-identifier anthropic-edc \
  --opt-in disabled \
  --region us-east-1
```

EFS then stays limited to the projects of eligible end customers. Opting out could end the account's zero data retention too, so an account that has it is the wrong one to use.